Driving vulnerabilities ever closer to zero is the future goal Anthropic sets for cyber defenders, to be reached by building a durable advantage. Before that comes an immediate task, which is locating and repairing whatever is exposed right now. Anthropic addresses this argument to defenders in government, open source, research and across industries, and makes it on the cybersecurity solutions page of claude.com.